**`cleanupPeriodDays` and session stores**

`cleanupPeriodDays` is the setting that sweeps local transcripts under `CLAUDE_CONFIG_DIR`, the config directory where the Claude Code subprocess writes them. With the Claude Agent SDK, this sweep is independent of any `SessionStore`, the adapter that mirrors transcripts to external storage. One exception limits its reach: a run resumed from the store leaves no local transcript behind. For such runs, the retention you apply to the store is the only retention there is.